Four parts make up the review output: a Summary with the overall assessment, Detailed Findings listing each issue, Revised Sections showing before/after text, and Legal/Compliance Flags listing legal or compliance concerns separately. This is the output format that Claude is instructed to follow by the brand-review skill, which a user runs with `/brand-review` in the marketing plugin from Anthropic's knowledge-work-plugins repository.